**Worked Example: Checking a Pipeline Number in Coefficient SuperAgent**

Suppose a sales manager uses Coefficient SuperAgent, the data agent plugin from the Claude marketplace, and types the example question from its listing: "What was new pipeline by region last quarter?" The question is in plain language, and Coefficient says SuperAgent answers it the way the company's data team would, with lineage to prove it.

*Seeing the result.* SuperAgent shows results as charts, dashboards and data tables right in Claude, so the regional figures can be read in the conversation. If the manager wants to compare them with a team dashboard, that dashboard can be opened in Claude too, with its filters working.

*Questioning the result.* Imagine that one region's total looks higher than the manager expected. SuperAgent shows three things for every answer: the source data it queried, the filters it applied and the calculations it applied. The manager reads these first. To go further, the manager opens the rows behind the answer in a sortable, searchable data table, searches for that region and checks the numbers directly.

*The related tools.* All of SuperAgent's tool names start with `coeff_`. Those for data sources and queries are `coeff_list_data_sources`, `coeff_describe_data_source`, `coeff_connect_data_source`, `coeff_query` and `coeff_fetch`. Those for display are `coeff_show_chart`, `coeff_show_data_table`, `coeff_list_dashboards` and `coeff_open_dashboard`.